**Adding a plugin marketplace hosted on claude.ai to Claude Code**

A marketplace hosted on claude.ai is added by name. Run `claude plugin marketplace list`, find the name in the `From claude.ai:` part of the output, and pass it to the add command with `--claudeai` (Claude Code v2.1.273 or later).

```bash
claude plugin marketplace list
claude plugin marketplace add --claudeai claudeai-organization-library
```

Because the marketplace is hosted for your account, no settings file declares it, and you can't distribute it through a project's `.claude/settings.json`. Combining `--claudeai` with `--scope` or `--sparse` is refused.